A tester at a wedding-invitation service discovers that the "special requests" field lets a customer steer Claude into writing anything at all. The proper repair means rebuilding the order form, and the engineers who own it are booked for months. The product manager suggests logging the bug and leaving the offering's classification as it is.

On Claude Platform, an offering counts as non-promptable only when the product enforces its limits, and fixing gaps in a limit is one of the guardrails that keep it working. If a gap can't be fixed promptly, the offering should be treated as promptable.

The service has two options. It can close the gap promptly, or it can treat the invitation writer as promptable. Anthropic's "Requirements for promptable and non-promptable offerings" page lists what a promptable offering requires.